# Design note: input tokens when the prompt cannot shrink

**Context.** The example agent in the Claude Cookbook's latency optimization guide (November 2, 2026) runs on the Claude API through a Python loop, `run_task()`. Most of its prompt is a policy manual, and its tasks take only a few model calls.

**Options rejected for this agent.** Trimming the input was not practical because the tasks needed the manual. Pre-warming the cache was dropped because the prompt was too short for it to make a difference. Message threads, which avoid resending the conversation, save something on every call, but these tasks made too few calls for the saving to accumulate.

**Option kept.** Prompt caching, which stops the API from reprocessing the same prefix, stayed on. On this agent's eval it lowered cost by 85% and changed neither latency nor accuracy, so it earned its place on cost. It joined the baseline with three other clear wins: streaming plus UI during thinking; a turn cap, last-call message and timeout; and structured answers recorded through an answer tool with fixed fields.

**Placement.** The notebook's `cached()` helper marks a content block as a cache breakpoint. It is applied once to the system prompt and, on every request, to the final block of the opening user turn and of the most recent one.

```python
system = [cached({"type": "text", "text": prompt})]
history = [{"role": "user", "content": [{"type": "text", "text": first}]}]

# before each request
messages = list(history)
for k in {0, len(messages) - 1}:
    *before, last = messages[k]["content"]
    messages[k] = {"role": "user", "content": [*before, cached(last)]}
```

The newest turn changes with every call, so the marks go on the `messages` copy and are rebuilt each time. The `history` list that persists across calls stays free of stale breakpoints.